**`BetaMessageDeltaUsage` (Claude Platform, beta Messages API)**

`BetaMessageDeltaUsage` is a beta Messages API object whose token counts are cumulative. Three of them, `input_tokens`, `cache_creation_input_tokens` and `cache_read_input_tokens`, are each a number of at least 0 or null. The fourth, `output_tokens`, is a number. Among its other fields are `iterations`, the per-iteration token usage breakdown, and `server_tool_use`, the number of server tool requests; both can be null.

```
input_tokens: number or null
cache_creation_input_tokens: number or null
cache_read_input_tokens: number or null
output_tokens: number
iterations: BetaIterationsUsage or null
server_tool_use: BetaServerToolUsage or null
```